**Question.** The Agent Skill I'm approving has no scripts, URLs, or secrets. It only tells Claude to call a tool on one of our MCP servers. That's low risk, surely?

**Answer.** Enterprise vetting of Agent Skills rates it High concern. MCP server references are one of the five High indicators in the risk tier assessment, and they stand on their own even when the Skill is free of code, network calls and credentials. The reason is that such a reference extends access beyond the Skill itself.

You can spot them in the Skill's instructions by their shape, a server name and a tool name joined by a colon:

```text
ServerName:tool_name
```

Include each one in the list of commands, file operations and tool references that the review checklist asks you to compile.